**Why Claude Code could wait for hours on a stuck MCP tool**

Picture a tablet installation that hangs and never completes. The MCP tool watching it still wakes every 30 seconds and sends Claude Code a progress update, a brief note on how far it has come. Each note restarts Claude Code's timer, so the built-in idle timeout is never reached and the call can drag on for hours. The safeguard belongs in the tool itself: any tool that reports progress while waiting should also set a maximum time to wait.